**Q: My MCP server has tools as well as prompts. Should I keep them separate, or can a prompt point Claude at a particular tool?**

A prompt can name a tool right in its text. An MCP server prompt is a pre-built set of instructions that clients send to Claude, and those instructions can say which tool to use. A "format" prompt for rewriting documents in Markdown does this with the line "Use the 'edit_document' tool to edit the document," placed after the instructions about headers, bullet points and tables. The same consideration applies to every prompt on a server: while writing it, think about how it will work with the server's tools and resources.